A consultant named Tomás has a working Terraform block that lists a client's saved memories. Before he tunes it, he wants to know which settings he can adjust and where the results end up.

The `anthropic_beta_memories` data source in the Anthropic Terraform provider (public beta) requires only `memory_store_id`. It accepts five optional arguments: `betas` for extra `anthropic-beta` header values, `depth` for how far below the prefix to list, `max_items` for the most items to fetch, `path_prefix` for filtering by path, and `view` for whether content is included.

```hcl
data "anthropic_beta_memories" "notes" {
  memory_store_id = "memstore_..."
  path_prefix     = "/notes/"
  depth           = 1
  max_items       = 10
  view            = "basic"
}
```

The results come back in `items`, a read-only attribute list. Tomás cannot set `items`; he reads from it fields such as `id`, `path` and `updated_at`.